`{"type": "browser_toolset_20260801"}` is the complete `tools` entry for browser use on the Claude API. It has no `name` field, and the request needs no beta header.

```json
{"type": "browser_toolset_20260801"}
```

Browser use is a client-side tool: Claude drives a browser that your own application runs. It works on Claude Opus 4.8 and later, Sonnet 5 and later, Haiku 5.5, and Fable and Mythos models, and it isn't available in Managed Agents.